An eval task can go wrong by saying too little or too much. Too little means no clear pass condition, or an unstated required output, filename, format or target; too much means a recipe that removes every decision from the model. A loose instruction such as "respond *helpfully*" makes scores depend on the grader's opinion as much as on capability. The test is to imagine two independent domain experts judging one model output and ask if their pass or fail calls would match. The eval-audit-and-sweep skill in `anthropics/cwc-workshops` lists this check as unambiguous success criteria.